Late on a Tuesday, a research assistant at a university lab notices that the server linking Claude.ai to the lab's literature database has started misbehaving. While investigating, he also thinks of an improvement that would make the connection more useful. He wonders where each of these should go.

Both belong in the Issues section of the GitHub repository anthropics/claude-ai-mcp, the communication hub for Model Context Protocol (MCP) integration in Claude.ai. Issues there has two purposes: reporting bugs with MCP servers or integrations, and requesting new features or improvements.

So the assistant opens Issues in anthropics/claude-ai-mcp to report the fault with his MCP integration, and he uses the same section to request the improvement. The Announcements category in the repository's Discussions has a different job, which is notifying subscribers of technical changes.